**Proxy-only egress (Claude apps gateway)**

Proxy-only egress is a Claude apps gateway mode, available on v2.1.277 or later, in which the gateway sends hostnames to your forward proxy without resolving them. Use it when the proxy refuses `CONNECT` to an IP address, or when the pod reaches other hosts only through the proxy and can't resolve public DNS names itself. Enable it only if the proxy's allowlist is at least as strict as the gateway's own check. A proxy that connects anywhere it's asked removes the gateway's SSRF (server-side request forgery) guard for the requests it carries.